An infrastructure engineer's deploy script calls `terraform`, which Claude never names in its command line. He wonders whether a path he blocked stays blocked once Claude runs the script and the script launches other programs, or whether he has to wrap each tool himself.

No wrappers are needed. Claude Code enforces the `sandbox.filesystem` lists, which set the paths that sandboxed commands can read and write, at the OS sandbox boundary. They therefore apply to every subprocess that a sandboxed command starts, such as `kubectl`, `terraform`, or `npm`. With the entry below, the programs his sandboxed script launches can't read the file either:

```json
{
  "sandbox": {
    "filesystem": {
      "denyRead": ["~/.pgpass"]
    }
  }
}
```

This covers sandboxed commands. A command excluded through `sandbox.excludedCommands` can run unsandboxed, with the same access to files that he has.